**Worked example: two ways to start the value-creation command**

An associate at a private equity firm has installed the private-equity vertical plugin from Anthropic's anthropics/financial-services repository on GitHub and wants a plan for a company the firm has just acquired. The plugin's value-creation slash command, in the file `commands/value-creation.md`, carries the description "Build a post-acquisition value creation plan" and the argument hint `"[company name]"`. The name is optional, so the associate can start in either of two ways.

The full instruction text of the command reads:

```
Load the `value-creation-plan` skill and structure a value creation roadmap with EBITDA bridge, 100-day plan, and KPI dashboard.

If a company name is provided, use it. Otherwise ask the user for the target company details.
```

*Case one: a name is supplied.* The associate runs the command and includes the acquired company's name as the argument. The instruction for Claude in this case is to take that name as the company for the plan.

*Case two: no name is supplied.* The associate runs the command with the argument left empty. Here the command directs Claude to ask the associate for details of the target company, so a missing name leads to a question for the user.

In both cases the task is the same. Claude is instructed to load the skill named `value-creation-plan` and lay out a roadmap containing an EBITDA bridge, a 100-day plan and a KPI dashboard. Only the origin of the company information differs: the argument in the first case, the associate's reply in the second.

According to the repository's README, such output is draft work for review by a qualified professional, and users remain responsible for verifying it.